Keeping the highest level of support and reliability from Claude means running workloads on models that Anthropic lists as Active. A model can still return responses while being a weaker choice: once Anthropic stops recommending it and provides a replacement, it is likely to be less dependable than an active model. That working but no longer recommended state is named Deprecated, and traffic on such a model should be shifted to an active one.